Priya maintains internal tools at a logistics firm and is wiring Claude into a LlamaIndex notebook. She has her Claude API key in hand but sees no place for it in the line that creates the model, and she is unsure where it belongs.

The key goes in the `ANTHROPIC_API_KEY` environment variable. The Claude Cookbook recipe for LlamaIndex's `SubQuestionQueryEngine`, published March 1, 2024, sets it in Python before creating the LLM:

```python
import os
os.environ["ANTHROPIC_API_KEY"] = "YOUR Claude API KEY"

from llama_index.llms.anthropic import Anthropic
llm = Anthropic(model="claude-opus-5-5")
```

Priya replaces the placeholder text with her real key. In the recipe, the `Anthropic` object for Claude Opus 5.5 receives only the `model` argument, with no key passed to it.